"No answer, no charge, no quota used" is written in the design notes of a capture-the-flag hint generator. On that basis, its code resubmits declined prompts to the Claude API in a loop.

The note is unsafe for classifier refusals, the responses in which a safety check declines a request and `stop_reason` is `refusal`. A refusal that stops a response partway through is billed. Certain refusal categories are billed even before any output. Separately, every refused request counts against rate limits, whether or not it's billed.

The loop also gains little, because the same model usually declines the same request again. The developer should budget for billed refusals, count refused calls toward rate limits, and replace the loop with fallback, which sends the request to another model.